**Which request form retrieves a memory version on your platform?**

Retrieve a Memory Version is a beta endpoint that reads one entry from a memory's change history in a Claude memory store. The host and the authentication depend on where you run. All three forms below send `anthropic-version: 2026-10-21` and `anthropic-beta: agent-memory-2026-07-22`. Those two headers and `anthropic-workspace-id` are the endpoint's optional headers, and `anthropic-beta` takes an array of beta names.

**If you call the Claude API directly**, pass an API key as a bearer token:

```bash
curl https://api.anthropic.com/v1/memory_stores/$MEMORY_STORE_ID/memory_versions/$MEMORY_VERSION_ID \
    -H 'anthropic-version: 2026-10-21' \
    -H 'anthropic-beta: agent-memory-2026-07-22' \
    -H "Authorization: Bearer $ANTHROPIC_API_KEY"
```

**On Claude Platform on AWS**, use the regional host, sign with AWS SigV4, and name the workspace in a header:

```bash
curl https://aws-external-anthropic.$AWS_REGION.api.aws/v1/memory_stores/$MEMORY_STORE_ID/memory_versions/$MEMORY_VERSION_ID \
    -H 'anthropic-version: 2026-10-21' \
    -H 'anthropic-beta: agent-memory-2026-07-22' \
    --aws-sigv4 "aws:amz:$AWS_REGION:aws-external-anthropic" \
    --user "$AWS_ACCESS_KEY_ID:$AWS_SECRET_ACCESS_KEY" \
    -H "x-amz-security-token: $AWS_SESSION_TOKEN" \
    -H "anthropic-workspace-id: $ANTHROPIC_AWS_WORKSPACE_ID"
```

**With Google Cloud (Anthropic managed)**, put the project and workspace in the URL and obtain the bearer token from `gcloud`:

```bash
curl https://claude.googleapis.com/v1/projects/$ANTHROPIC_GOOGLE_CLOUD_PROJECT/locations/global/workspaces/$ANTHROPIC_GOOGLE_CLOUD_WORKSPACE_ID/invoke/v1/memory_stores/$MEMORY_STORE_ID/memory_versions/$MEMORY_VERSION_ID \
    -H 'anthropic-version: 2026-10-21' \
    -H 'anthropic-beta: agent-memory-2026-07-22' \
    -H "Authorization: Bearer $(gcloud auth application-default print-access-token)"
```

The workspace is the detail most easily mixed up. The AWS request carries it in the `anthropic-workspace-id` header, the Google Cloud request carries it as a path segment before `/invoke`, and the direct request shown here does not specify one. Every URL ends in the same `/v1/memory_stores/.../memory_versions/...` path.